**Why a blank bid field never appears as zero**

When a supplier leaves out a value such as tooling or lead time, the bid comparison marks it *not stated*; zero is never substituted. The comparison is calculated by code from the bid records and comes with a figures block. Each quantity break gets a table of its own, listing unit price, extended price, tooling, minimum order quantity (MOQ), lead time, clauses, exceptions and validity, plus a Source column giving the file behind every bid. This is Step 12 of supplier-quote-request, a skill in the Claude for Manufacturing plugin.